**Q: I'm adding a public method to the beta `Messages` resource in anthropic-sdk-python. Is there anywhere else I have to wire it up?**

Yes, in the Bedrock and Vertex client files. Under the repository's own rules in REVIEW.md, a new public method on `Messages` or `AsyncMessages` in `src/anthropic/resources/beta/messages/messages.py` is reported as Important if either of these files does not assign it:

- `src/anthropic/_cloud_clients/bedrock/_beta_messages.py`
- `src/anthropic/_cloud_clients/vertex/_beta_messages.py`

One exemption exists: an endpoint the platform does not serve may be left off. If Bedrock or Vertex does not serve the endpoint behind your method, you can omit the assignment from that platform's file.